**`claude plugin prune`**

`claude plugin prune` is a Claude Code shell command that cleans up orphaned plugin dependencies. It removes dependencies that were installed automatically and that no installed plugin needs anymore. Plugins you installed yourself are never removed by it. You run it from your shell or a script, outside a Claude Code session, and `autoremove` works as an alias.

```bash
claude plugin prune [options]
```